**We've shipped with Claude's computer use tool for a while. How does the batch contract differ for the browser toolset?**

Two things change in the Claude API's browser use tool (`browser_toolset_20260801`); the rest carries over, including one `tool_result` for every `tool_use` in the next `user` message.

The first difference is the halt text that answers calls skipped after a failure, which for the browser is `Not executed: an earlier action in this turn failed.`

The second is what a successful result's `content` holds. For the four tab-management members (`new_tab`, `switch_tab`, `close_tab`, and `list_tabs`), the content must be exactly one `browser_state` block, the block that reports tab information, and neither text nor an image may accompany it. Results from all other members keep their text or image and may add a `browser_state` block alongside.